# Design note: delivering Claude Desktop SSH client settings to a mixed fleet

**Context.** Two keys control the SSH client for Claude Desktop remote sessions: `sshTransport` selects the client, and `sshClientPath` names a specific SSH program. On Windows they can come from the registry, from a bootstrap server, or from the Enterprise Admin Console.

**Central delivery wins over the registry.** An available bootstrap response replaces both registry values, and so does the console's configuration. The replacement happens even when the central configuration omits the keys, so silence does not mean "keep what the registry says". An organization that uses a bootstrap server or the console therefore has to define both values there, not in the registry alone.

**Central values are not limited to Windows.** The server or the console also serves its values to the macOS and Linux devices that it covers. There, `builtin` moves the device to the built-in client, and a Windows path in `sshClientPath` breaks SSH connections.

**Consequences for a bootstrap server.** The server should send values intended for Windows only to Windows devices. Omissions leave a trace: when a response lacks one of the two keys and the registry sets it, Claude Desktop 4.29.0 or later records this text, along with the key's name, in `ssh.log` in the logs directory:

```
the device profile sets
```

**Consequences for the Enterprise Admin Console.** Two kinds of client cannot be delivered this way. A client that isn't Microsoft's doesn't connect when it comes from the console, and the same holds for a path that starts with `%LOCALAPPDATA%\`.